A young appointment-reminder company will soon handle protected health information (PHI) for its first dermatology customer. It has no Business Associate Agreement (BAA) yet and no Legacy Zero Data Retention (ZDR). Its developer also wants safeguards on an internal Claude bug-triage assistant and asks how many organizations that takes.

It takes two. Enterprise Frontier Safeguards (EFS), in beta on Claude Platform, runs in an organization that has no PHI in any of its workspaces, and the triage assistant goes there. The reminder workload goes in a separate organization with HIPAA readiness turned on. Since HIPAA readiness needs a BAA with Anthropic, the company has to get that agreement for the PHI organization's setup. The same layout applies to a company without Legacy ZDR that already holds a BAA.